**The RBAC Group Lifecycle in the Claude Organization API**

An RBAC Group (RBAC stands for role-based access control) is a group in a Claude Enterprise tenant that has Users as members and can have roles attached. The Claude platform's organization API handles the group resource itself through five operations under `/v1/organizations/rbac_groups`.

```
POST   /v1/organizations/rbac_groups
GET    /v1/organizations/rbac_groups
GET    /v1/organizations/rbac_groups/{rbac_group_id}
POST   /v1/organizations/rbac_groups/{rbac_group_id}
DELETE /v1/organizations/rbac_groups/{rbac_group_id}
```

Creation comes first. A `POST` to the collection path creates an RBAC Group in the tenant, and any group made through the API carries the source type `"direct"`.

Reading takes two forms. A `GET` on the collection path lists the RBAC Groups in the Claude Enterprise tenant. Adding an ID to the path narrows the `GET` to the single group with that ID.

Updating also uses `POST`, but on the path that includes `{rbac_group_id}`. This operation changes the group's name. It is unavailable for groups that an identity provider has provisioned, which have the source type `"scim"`: the API cannot modify them.

Deletion ends the lifecycle with a `DELETE` on the group's own path. The restriction on `"scim"` groups here comes with a condition. Such a group cannot be deleted via the API while a directory is connected.

The path therefore determines what `POST` does. Without a group ID the request creates a new group, and with a group ID it renames an existing one.